**`status.healthy` after a fix**

`status.healthy`, the field that the Claude Admin API reports for a customer-owned storage bucket (beta header `efs-2026-10-01`), usually stays `false` until Anthropic's next daily check passes. The organization webhook event `external_storage.recovered` (beta) might not arrive, so don't wait for it. When the field is `false` but writes to the bucket still work, look for a changed setting. An added lifecycle rule is one such change, and it also fails the check.